An engineering director at a Claude Enterprise customer sees that a team member's per-user spending cap was raised through an automatically approved increase request. He wants the higher figure to stay, so he saves the same amount again. That does not work: setting the same amount leaves the automatic raise in place, and Anthropic still reverts the limit some time after the raise's `expires_at`.

What ends the raise for good is setting the limit to a different amount before the revert, either through the Spend Limits API or in claude.ai. The `auto_raise` field of the `SpendLimit` object then becomes `null` and the limit is not reverted, even if a later write sets the raised amount again. A later period's automatic approval can still start a new raise on the same limit.